**My test asserts two lookups per question, product then supplier. The follow-up made just one and the test failed. Did Claude forget a step?**

Probably not. Tool results from earlier turns remain in the `messages` history of a Claude API agent, so Claude can reuse them instead of fetching again.

Anthropic's inventory example, written for `claude-opus-5-6` with adaptive thinking, illustrates this with `get_record`, a tool that fetches a product or supplier record by ID. The first question, about MUG-7, triggers lookups of MUG-7 and supplier SUP-2. The follow-up, "How about MUG-9? Can both share one order?", triggers one call, for MUG-9. Claude takes SUP-2's 200-unit minimum order from the first turn's result. The records are made up and the output text is illustrative. Consider asserting on the final answer instead of a fixed call count.